# Migration log: four model-picker backends

A company fills a model dropdown from four backends, each listing Claude models with a beta name held in `beta`. These entries record the edits needed for the SDK versions that use API version `2026-10-21`, where non-beta Models methods take no betas.

**Python (`anthropic` 2.0.0).** The type checker rejected `client.models.list(betas=[beta])`, which is a `TypeError` at run time. `client.models.retrieve()` has the same restriction, and `anthropic.types.ModelListParams` offers no `betas` key.

```python
page = client.beta.models.list(betas=[beta])
```

**C# (`Anthropic` 13.0.0).** `ModelListParams` and `ModelRetrieveParams` in `Anthropic.Models.Models` have no `Betas` property. Classes with matching names in the beta namespace are the ones `client.Beta.Models` expects.

```csharp
using Anthropic.Models.Beta.Models;

var page = await client.Beta.Models.List(new ModelListParams { Betas = [beta] });
```

**Java.** The classes in `com.anthropic.models.models` lost `betas()`, and their builders lost `betas` and `addBeta`. The imports moved to `com.anthropic.models.beta.models`.

```java
ModelListPage page = client.beta().models().list(ModelListParams.builder()
    .addBeta(beta)
    .build());
```

**PHP.** The named argument on `$client->models->list()` threw `Error: Unknown named parameter $betas`, as it does on `retrieve()`.

```php
$page = $client->beta->models->list(betas: [$beta]);
```

A second PHP call used no betas and stayed on `$client->models`, but it passed its arguments by position. With `betas` out of the signature, `workspaceID` and `requestOptions` each shift up one slot in both non-beta methods, so that call had to be realigned.